Claude Tag Bundles work well for automated provisioning and for revocation. A pipeline can grant teams their tools by attaching a Bundle, which is a named set of access for Claude, to a Slack channel or workspace. Bundles also suit the case where access given to a channel or workspace has to be taken back. An organization already using Terraform can manage Claude Tag with Terraform. The Claude Tag API is in beta and available only to Claude Enterprise organizations.